**44% off two calls by relocating a timestamp**

A total of $0.0966 against $0.1712, or 44% less, was the recorded result of one small prompt change in the Claude Cookbook's cost optimization guide of August 9, 2026. The costlier version stamped the current time into a cached system prompt, so both calls rewrote 12,995 tokens of prefix. The cheaper version placed the time in the user turn, which let call 2 read 12,969 cached tokens of the ~13K-token prefix. The feature at work was Claude API prompt caching with a byte-stable system prompt. Because model outputs are nondeterministic, another run may show other costs.